The `unpause` method on `client.beta.deployments` puts a paused scheduled deployment (an agent on a recurring cron schedule) back in service in Claude Managed Agents (beta header `managed-agents-2026-04-01`). It clears `paused_reason`, the field that records why the deployment was paused, and firing resumes from the next scheduled occurrence. Triggers that fell within the paused period are not backfilled. In the Python SDK:

```python
client.beta.deployments.unpause(deployment.id)  # no backfill of missed triggers
```